**`event_start` has no text. Anything to do with it?**

*The first preview event on my Claude Managed Agents stream only announces an ID. In Python, what should my handler do?*

Use it to seed the preview. In the Managed Agents beta, `event_start` carries the type and `id` of the upcoming event. No snapshot exists yet, so pass `None` to the Python SDK's accumulator helper and store the result under the announced ID:

```python
case "event_start":
    snapshot = accumulate_managed_agents_event(None, event)
    if snapshot is not None:
        previews[event.event.id] = snapshot
    print(event.event.type, event.event.id)
```

Here `previews` is your dictionary of snapshots keyed by event ID. Keep the `is not None` check before saving. Read `event.event.type` to learn what's being previewed: `agent.message` is followed by `event_delta` text, while `agent.thinking` gets the `event_start` and no deltas.